# Worked example: a text adventure whose rules shift mid-game on Claude

A studio builds a story game as one long Claude conversation. Three game events call for three mid-conversation features.

**Event 1: a new chapter adds lasting instructions.** This is a mid-conversation system message. It is generally available on the Claude API, Claude Platform on AWS, Amazon Bedrock, Vertex AI and Microsoft Foundry.

**Event 2: a spell briefly alters the narration.** A turn-scoped system message, which uses `clear_at`, suits this. It is in beta on the same five platforms under `mid-conversation-system-clear-at-2026-08-21`; Bedrock and Vertex AI need the value passed as a beta.

**Event 3: the player finds an item that unlocks a tool.** Mid-conversation tool changes are also in beta, with two values. `mid-conversation-tool-changes-2026-07-01` handles changes by reference. `inline-tools-2026-09-15` handles changes by value or by reference, and is listed for the Claude API, Claude Platform on AWS, Claude Models on Google Cloud (Anthropic managed) and Microsoft Foundry. The studio wants to change tools by value, so it needs the second.

**Choosing the model.** The prototype ran on Claude Sonnet 5, which supports none of the three features. One list governs them all: Claude Opus 4.8, Opus 5, Opus 5.5, Opus 5.6, Sonnet 5.5, Sonnet 5.6, Haiku 5.5, Fable 5, Fable 5.1, Fable 5.2, Mythos 5, Mythos 5.1 and Mythos 5.2. The studio picks Claude Sonnet 5.6.

**Choosing the platform.** Bedrock drops out. Its Converse API takes no mid-conversation system messages, InvokeModel refuses them on ARN-versioned and older Mythos models, and the docs rule out tool changes through InvokeModel. Vertex AI is not listed for by-value changes. The game ships on the Claude API with the `clear_at` and inline-tools betas.